Hana leads a release team and told her admin to let Claude do everything in GitHub without interruptions. He allowed all tools with a single rule, but Claude still pauses before merging a pull request.

In Claude Desktop on third-party inference, an `allow` for `"*"` in the `toolPolicy` (per-tool approval locks) of the local, built-in GitHub connector doesn't cover seven irreversible tools: `merge_pull_request`, `push_files`, `create_or_update_file`, `delete_file`, `actions_run_trigger`, `pull_request_review_write`, and `delete_repository`. When one of them prompts, Hana can still approve it for the rest of the task, unless the admin has set that tool to `ask`. Auto mode differs: in version 19.39161.1 or later, a task in Auto mode can call write tools without a prompt, including these seven.